**Collapsing several results for one call into one**

Take an export tool whose call has a running result in an early message and its real output in a later one. Once the call has ended, whether by finishing or because you ended it, write the output that Claude should keep into the position of the first result and strip wording about running. Remove the later result, discard a `user` message left with nothing in it, and append a `user` message if Claude's response is now last. In the Claude Messages API, the async call has then become an ordinary call.